**Claude Opus 4.5: effort with `budget_tokens`**

Claude Opus 4.5 is unique among extended-thinking-only models in supporting the Claude API's `effort` parameter. On this model, effort does not replace `budget_tokens`, the setting for the thinking token budget; the two operate side by side. Configuration follows an order. First choose the effort level that suits the task. Then size `budget_tokens` according to the depth of reasoning the task calls for.